A junior engineer setting up a homework-feedback agent for a tutoring service ran `kubectl create namespace` twice and moved on. His mentor asks whether either namespace carries any pod security setting yet, and neither does.

A Kubernetes install of self-hosted Claude Managed Agents labels both of its namespaces right after creating them. `cma-server` holds the servers, and `cma` holds the dispatcher and the sandbox pods that run the agent's tools. The same pair of labels goes on each: `pod-security.kubernetes.io/enforce=restricted` sets the enforced level, and `pod-security.kubernetes.io/enforce-version=latest` sets its version.

```bash
kubectl label namespace cma-server pod-security.kubernetes.io/enforce=restricted pod-security.kubernetes.io/enforce-version=latest
kubectl label namespace cma pod-security.kubernetes.io/enforce=restricted pod-security.kubernetes.io/enforce-version=latest
```

He runs both lines before installing either Helm chart, using the cluster-admin rights or equivalent that the install requires.